Every time the veterinary clinic's developer sets up her appointment-triage assistant, she runs a fragile shell script that recreates its configuration, secrets and reference notes. She wants to declare those pieces as code and keep them.

The Anthropic Terraform provider has eight resources that set up Claude Managed Agents:

- `anthropic_beta_agent`
- `anthropic_beta_environment`
- `anthropic_beta_vault`
- `anthropic_beta_vault_credential`
- `anthropic_skill`
- `anthropic_beta_memory_store`
- `anthropic_beta_memory`
- `anthropic_beta_deployment`

She creates each one once, and it lasts across sessions, so nothing has to be rebuilt per session. All of them land in the workspace that the provider acts in. On the Claude API, the credential determines that workspace, and the provider block's optional `workspace_id` checks it. A personal or service account key scoped to the organization is the exception, because it acts in the workspace that `workspace_id` names. The types with `beta_` in their names call beta APIs.